Zoom Events Video On-Demand (VOD) channel endpoints are mapped to OAuth scopes in the granular scopes reference of the Zoom plugin, found in Anthropic's knowledge-work-plugins repository. Create VOD channel takes `zoom_events:write:vod_channel`, Get VOD channel details takes `zoom_events:read:vod_channel`, and Delete VOD Channel takes `zoom_events:delete:vod_channel`. List channels has the scope `zoom_events:read:list_all_vod_channels`. Two endpoints, Update VOD channel and VOD channel actions, share `zoom_events:update:vod_channel`. Every one of these scopes is also given with an `:admin` suffix.